Scribd, Inc. was developing a playbook from its work on AI-generated metadata at the time of Anthropic's case study. The company had used Claude to create metadata such as descriptions for user-uploaded documents and was continuing to refine and expand that use. The playbook was meant to be applicable to other types of metadata and to other content enhancements.